**A conversation about sampling settings on the Claude API**

Two engineers are reviewing a service that calls the Claude API. The newer one has noticed that a colleague deleted `top_k` from every request.

**Noor:** Why was `top_k` taken out? The model we call hasn't been retired.

**Elias:** Retirement of models is only half of what Anthropic deprecates. Now and then it deprecates a request parameter too, when the parameter no longer applies to current models. That happened to `temperature`, `top_p` and `top_k`.

**Noor:** So what actually breaks, and when?

**Elias:** There are two routes. A new model can reject a deprecated parameter. Separately, a new API version can remove the parameter for every model. These three went down both routes.

**Noor:** Which version removed them?

**Elias:** API version `2026-10-21`. Send any of the three under that version and the request comes back with a 400 error, whichever model it names.

**Noor:** Then staying on an earlier version keeps us safe.

**Elias:** Not on every model. Earlier API versions return the same 400 error when two conditions hold together: one of the parameters is set to a non-default value, and the model is Claude 4.7 or later, or Claude Mythos Preview.

**Noor:** We used `top_k` to influence how the answers come out. What takes its place?

**Elias:** No other parameter is recommended. The replacement is to omit all three and guide the model's behavior with prompting. Whatever we wanted from the output, we now describe in the prompt, and then we test the results on our own tasks.